# Envelope encryption in Anthropic's customer-managed encryption keys

Customer-managed encryption keys (CMEK) let an Anthropic customer hold the key that protects the customer's stored data. The design has two layers. Anthropic encrypts stored data with data keys, and the customer's key encrypts those data keys, an operation called wrapping. This arrangement is known as envelope encryption.

The customer's key sits in a key management service (KMS), which is one of AWS KMS, Google Cloud KMS, or Azure Key Vault. The cloud provider might bill for the key. Whenever Anthropic needs to write or read data, it asks that KMS to wrap or unwrap a data key.

Of the three things involved, only one kind travels between Anthropic and the customer's cloud:

| Item | Where it goes |
|---|---|
| Data keys | They cross between Anthropic and the customer's cloud. |
| The customer's key | It never leaves the KMS, and Anthropic holds no copy. |
| Stored data | It is never sent to the KMS. |

The KMS therefore operates on data keys, while the data keys encrypt and decrypt the stored data at Anthropic.

This division has a performance consequence. Because Anthropic has no copy of the customer's key, every wrap and every unwrap is a round trip to the KMS. Those trips can add a little latency when stored data is read or written.